A move between a Claude Tag Bundle's write access list and read-only list is one update carrying both lists, which can't overlap. If an `owner/*` entry covers a repository that you're making read-only, replace that entry too. The Python SDK call below, from the Claude Tag API (beta, Claude Enterprise organizations only), makes `acme/api` read-only.

```python
client = anthropic.Anthropic()

result = client.beta.organization.claude_tag.bundles.repositories.update(
    "capp_011CZkZjLP1cWxj5EtMmdgbq",
    repositories=["acme-labs/*", "acme/web"],
    read_only_repositories=["acme/api", "acme/docs"],
)
```